**How do I archive a Managed Agents session through the API?**

*I have a session ID and I want to archive that session. What's the call?*

Use the Archive Session endpoint in the Managed Agents beta of the Claude API. Send an HTTP POST to this path:

```
POST /v1/sessions/{session_id}/archive
```

The session is identified by the path parameter `session_id`, which is a string. You put the ID straight into the URL, so for a session such as `sesn_011CZkZAtmR3yMPDzynEDxu7` the path becomes `/v1/sessions/sesn_011CZkZAtmR3yMPDzynEDxu7/archive`. Because Managed Agents is in beta, the example request also carries the header `anthropic-beta: managed-agents-2026-04-01`.